**Q: We call Claude through Amazon Bedrock. What should I check before deploying version 1 of the Python SDK?**

Check the region and your stream handling. On the `anthropic` Python SDK 1.x, `AnthropicBedrock()` and `AsyncAnthropicBedrock()` raise `ValueError` at construction when no region is found, where 0.x warned and fell back to `us-east-1`. The lookup order is `aws_region=`, then `AWS_REGION` / `AWS_DEFAULT_REGION`, then the region configured for the boto3 session or `aws_profile`. Hardcode the old default only if that is the region you were really using:

```python
client = AnthropicBedrock(aws_region="us-east-1")
```

For streaming, event types that the SDK doesn't know are now skipped, and the only known case is the `amazon-bedrock-invocationMetrics` frame. Code that filtered those frames out can be deleted. Code that consumed them loses the metrics, and the SDK asks such users to open an issue.